**Q: Do pending join requests cost us anything? I'd like to vet people before they land in our Claude organization.**

Choose "Require admin approval" as the New member approval mode, found under User provisioning in Organization settings > Organization and access on Claude Team and Enterprise plans. In this mode, an admin reviews and approves each join request individually, and users aren't added to the organization until that approval happens.

Billing begins when the request is approved, not when it is submitted. Check your seat count before approving: if no seats are available at that point, a new seat is purchased.